Before retiring an old invoice-processing bot, Amara wants to see every Claude API key that operates under the bot's identity. Guessing from key names has already misled her once.

The List API Keys endpoint in the Claude API, `GET /v1/organizations/api_keys`, has a filter built around identity. The optional query parameter `principal_ids[]` is an array of strings, and it filters by the ID of the user or service account that an API key acts as. If the bot runs as a service account, Amara passes that service account's ID and gets back the matching keys. A user's ID, such as `user_01WxYzAbCdEfGhJkMnPqRsTu`, works the same way for keys that act as a person.

An empty value has its own meaning: it matches the API keys that act as neither a user nor a service account.